**Q: If Enterprise Frontier Safeguards means zero data retention, is safety monitoring simply switched off for our Claude traffic?**

No. Enterprise Frontier Safeguards gives eligible organizations Zero Data Retention (ZDR) on Claude's most capable models, and automated safety monitoring still finds and flags cases. The thing that is always off is Anthropic Human Review, which means reviewing flagged cases is your own team's job.

Encrypted copies of your prompts and responses, called Sealed Safety Data, are written to storage that your organization owns.

To handle the review work, use the Safety Cases API. It lets your own tools list Safety Cases, read the flagged messages in them, and send your team's response.